# Choosing a transport for an MCP server in TypeScript (SDK v2)

The Model Context Protocol (MCP) TypeScript SDK v2 can serve one server factory, a function such as `createServer` that builds and returns an `McpServer`, over two transports. The Node/TypeScript SDK v2 guide in the mcp-builder skill (anthropics/skills repository) gives a short rule for picking between them.

**Choose stdio when a host launches the tool locally as a subprocess.** Calling `serveStdio(createServer)` makes the process take requests from stdin and send responses to stdout. Stdout then belongs to the protocol, so your own code must never write to it: a single `console.log` corrupts the JSON-RPC stream. Send logs through `console.error`.

```typescript
serveStdio(createServer);
console.error("example-mcp-server running on stdio");
```

**Choose Streamable HTTP for a remote service or for multiple clients.** Here `createMcpHandler(createServer)` produces a web-standard handler, and how you mount it depends on where it runs.

- *Express:* wrap the handler with `toNodeHandler`, which adapts it to Express.

```typescript
const handler = createMcpHandler(createServer);
const app = createMcpExpressApp();
const nodeHandler = toNodeHandler(handler);
app.all("/mcp", (req, res) => void nodeHandler(req, res, req.body));
app.listen(3000, "127.0.0.1");
```

- *Hono or Fastify:* use the adapter packages `@modelcontextprotocol/hono` or `@modelcontextprotocol/fastify`.
- *Cloudflare Workers, Deno or Bun:* these are web-standard runtimes, and `export default handler` is the entire mount. Put `Host` and `Origin` checks in front of the handler, following the SDK's web-standard docs at `https://ts.sdk.modelcontextprotocol.io/v2/serving/web-standard.md`.